A trace query that pulls token usage from a compaction span needs attention after December 16, 2026. That day, Claude API tracing started covering compactions in Managed Agents sessions, and the model and token usage of a compaction were placed on the spans for its model requests. Point such queries at those model request spans instead. The span they used to read from is `anthropic.compaction`.